**Every single attestation now claims it may have an unloaded comment. Did someone bulk-add comments, or did my permissions drop?**

The message is evidence of neither. On the Security posture page in claude.ai, "This attestation may have a comment that couldn't be loaded" appears on every attestation, whether or not that attestation has a comment. Seeing it on a given control tells you nothing about whether a comment is saved there.

Permissions aren't the explanation, because the message does not depend on your role. An Owner might get it too. Reload the page and try again, and don't clear any attestation while the message is showing.